# Decision guide: who stopped the EDR install in Claude's VM?

When Claude Desktop can't confirm the install of an endpoint detection and response (EDR) sensor in Claude's virtual machine (VM), it sends `lam_vm_edr_extension_install_failed` to your OpenTelemetry collector. Alongside the user attribution identity, the record holds `edr_outcome_kind` (how the run ended) and `edr_outcome_reason` (the cause inside that kind). The five kinds are `switched_off`, `refused_host`, `refused_guest`, `script_failed` and `unknown`. The first three point to different parties.

**If the kind is `switched_off`,** Anthropic turned the integration off. A fully third-party deployment has no such switch. With reason `vendor_blocked`, `edr_vendor_id` shows the vendor you named in `workspaceVmEdrVendorId` (`coworkEDRIntegrationVendor` before Claude Desktop 19.28495.0). When Anthropic switched the integration off for all vendors, `edr_outcome_reason` is absent.

**If the kind is `refused_host`,** Claude Desktop or its Windows VM service declined, and the script never ran. Review your device management settings and where the package is located. Common reasons are `not_machine_managed`, `config_invalid`, `vendor_not_named`, `path_unresolvable`, `path_unreadable`, `path_bad_size` and `flag_state_unknown`. The last one means the app hasn't recently been able to check Anthropic's switch, and a fully third-party deployment never produces it.

**If the kind is `refused_guest`,** the refusal came from the VM, and again the script didn't run. Take the package and its signature to your vendor. Expect reasons such as `signature_file_missing`, `signature_invalid`, `signature_expired`, `vendor_unknown` and `script_missing`.

**If you don't recognize the value,** count the start as a failed install. The set of reasons can expand as Claude Desktop changes.